While wiring an inventory agent to a warehouse gateway, a developer needed a web address where the gateway could download public keys. He entered the address of the agent server itself, since it was already running.

That address does not work. In self-hosted Claude Managed Agents, agent identity uses an issuer URL: the place where you publish the public keys for the tokens that name your agents, and from which receivers (MCP servers or gateways) fetch them. The Managed Agents server doesn't serve the keys at the paths that receivers fetch, so it cannot be the issuer.

A static web host works. The issuer URL uses `https://`, has no path and no trailing slash, and sits on a hostname that you can keep. `https://agents.example.com` has the right form, while `https://agents.example.com/` and `https://agents.example.com/keys` do not.